**Q: From my laptop I can reach our internal MCP server without trouble, yet the proxy in our Claude Enterprise MCP tunnel says `DNS lookup failed`. Doesn't my test rule out the network?**

No, because your laptop isn't where the proxy connects from. For `DNS lookup failed` and for `upstream connection failed`, run your checks from the proxy's pod on Helm or from the proxy's container on Docker Compose. From there, confirm three things: that the route (the proxy entry pointing at your MCP server) has the right host and port, that DNS resolves that host, and that no firewall or network policy blocks the connection. On Helm with the chart's egress policy turned on, also make sure the server is listed in `networkPolicy.egress.mcpServers`.